Independent and read-only are the two properties to check before speeding up a batch of tool calls from a Claude API response. A weather lookup and a time lookup have both: neither modifies anything, and neither needs the other's output. Operations like these can usually be run concurrently without trouble, and doing so cuts latency. This is the parallel strategy for executing the multiple `tool_use` blocks, or tool call requests, that parallel tool use places in one assistant turn.